**Can someone give me test cases for the subtask parser in the orchestration example? Not sure which inputs it tolerates.**

`normalize_subtasks` in Anthropic's Python orchestration mode example for the Claude API cleans the `subtasks` input of the Workflow tool, which launches parallel subagents. It doesn't assume a tidy array:

```python
normalize_subtasks([" lint ", "", 7])      # ["lint"]
normalize_subtasks('["lint", "audit"]')    # ["lint", "audit"]
normalize_subtasks("lint\naudit")          # ["lint", "audit"]
normalize_subtasks("audit the config")     # ["audit the config"]
normalize_subtasks({"task": "lint"})       # []
normalize_subtasks("42")                   # []
```

A string is parsed as JSON first. If parsing fails, it is split into lines, or kept as a single subtask when it has no newline. Blank and non-string items are discarded, and the rest are stripped. Anything that still isn't a list yields `[]`, including a string such as `"42"` that parses to a number.